# Troubleshooting: getting an HR skill to your team in Claude

These entries concern skills in Claude, which are saved instructions for one task, run by typing `/` and the skill's name. The running example is `/first-week-plan`, an HR skill for drafting a new hire's first-week plan.

**"My request produced a good plan, but my team has nothing to run."**
The request has to be saved as a skill first. Return to the chat where the plan was drafted, send a message that begins like "Turn this request into a skill called first-week-plan" and describes what it should ask for, use and produce, then save the skill when Claude finishes. If skills are off for you, keep your first message and reuse it.

**"I can't share the skill with my People partners."**
Check two things. Sharing a skill with other people is offered on Team and Enterprise plans, so confirm your plan. Then find out whether skill sharing is off for your organization, because sharing is unavailable in that case.

**"I can share with individuals, but I can't publish to the organization."**
Publishing has an extra condition. On Team and Enterprise plans with skill sharing on, a skill can be published to the organization only if the admin allows it. Ask your admin, or share the skill with the specific colleagues who need it.

**"I shared the skill, but a partner isn't producing plans with it."**
Ask whether the partner has turned the skill on. Once they have, they can produce the plan the same way you do.

**"The skill gave a plan based on an earlier hire's notes."**
Replace the hiring manager's notes in the project before each new hire, then type `/first-week-plan` and the new details.